# Design note: what is kept when a Claude API request uses structured outputs

A structured outputs request to `/v1/messages` holds two kinds of data that are handled separately. One is message content, meaning the prompts and Claude's responses. The other is the JSON schema that describes the required shape.

**Message content.** Structured outputs are eligible for zero data retention (ZDR). The eligibility is qualified, and restrictions apply to Covered Models. Prompts and responses are processed with ZDR and are not kept beyond the API response, except when a model has data retention requirements of its own, or when retention is needed to comply with law or combat misuse.

**The schema.** The API compiles each schema into a grammar and caches it as an optimization. The cached schema lasts for up to 24 hours, counted from the last time it was used. This handling covers JSON outputs (`output_config.format`) and also strict tool use (`strict: true` on tools), because both go through one grammar pipeline.

**Consequence for HIPAA.** Structured outputs are HIPAA eligible, with a rule that follows from this split: protected health information (PHI) must stay out of JSON schema definitions. Compiled grammars are cached apart from message content and don't receive the PHI protections that prompts and responses get.

| Location | PHI allowed? |
| --- | --- |
| Prompts | Yes, under HIPAA safeguards |
| Responses | Yes, under HIPAA safeguards |
| Schema property names | No |
| `enum` values | No |
| `const` values | No |
| `pattern` regular expressions | No |

Message content is the only place in a structured outputs exchange where PHI should appear.